Hand-maintained sheets and manual exports are the usual origin of keys that carry stray trailing spaces or vary in capitalization, which stops two datasets from joining on them. Trimming the spaces and case-folding the text for comparison is the proposed remedy, and the sign of the problem is that a match appears at normalization rungs 1–2. Among the eight mismatch classes used by the `data-consolidate` skill in Anthropic's Claude for Manufacturing plugin, this one is Class 5, case and whitespace.